Before she recommends a talk on phone automation to her logistics company's engineering group, Hana wants some sign of scale. Her colleagues usually ask how much real traffic and how many builders stand behind the technology being discussed.

The claude.com page for "Voice and Intelligence: Building the Human Interface for Customer Experience," an on-demand webinar with speakers from Anthropic and Vapi, gives two figures. It says: "Built on the platform behind 1 billion+ calls and 1M+ developers." The first number counts calls and the second counts developers, and each carries a plus sign.

When Hana forwards the recommendation, she can quote that sentence exactly and attribute it to the webinar page. She can add that the speakers are Nikhil Gupta, CTO and Co-Founder of Vapi, and Marius Buleandra of Anthropic's Applied AI Team.